**Q: Is there anything in the Claude marketplace built for PE firms?**

Yes. The Claude marketplace on claude.com lists a plugin called Private Equity. Its listing describes it as "Private equity deal sourcing and workflow tools: company discovery, CRM integration, and founder outreach." Those three parts line up with the front end of a deal pipeline. Company discovery means finding target companies. CRM integration ties the work to a firm's customer relationship management system, which the plugin's deal-sourcing skill checks for existing relationships with a target. Founder outreach covers drafting personalized emails to the people who started those companies. The listing page offers an "Add to Claude" link for adding the plugin.